**`/resume` and other built-in commands in Claude Code cloud sessions**

`/resume` is a Claude Code built-in command that only runs in the terminal interface, so it isn't available in a cloud session. A cloud session is a Claude Code session that runs on cloud infrastructure, started for example from the browser at claude.ai/code. The same limit applies to every other command that only runs in the terminal interface. Cloud sessions do support the built-in commands that produce text output.